A podcast show-notes generator in Java crashes with an exception while reading Claude's reply. The code calls `asThinking()` on every piece of the response, including the pieces that hold the finished notes.

In the Claude Java SDK, each piece is a `ContentBlock`, which can be one of several variants such as thinking or text. `asThinking()` is the unwrap half of a boolean-and-unwrap pair, and it throws on the wrong variant. It belongs behind a check with `isThinking()`.

The other route uses `.thinking()` and `.text()`, which return `Optional<T>` and work with `.ifPresent(...)` or `.stream().flatMap(...)`. Blocks of another kind are skipped. Given `response`, the `Message` returned by `client.messages().create(params)`:

```java
for (ContentBlock block : response.content()) {
    block.thinking().ifPresent(t -> System.out.println(t.thinking()));
}

response.content().stream()
    .flatMap(block -> block.text().stream())
    .forEach(textBlock -> System.out.println(textBlock.text()));
```